Getting students ready for a future in which fluency with AI is essential is the purpose behind one of Claude Academy's courses. It works toward that readiness through enduring principles, covering the 4D Framework, applications of AI to learning, and career planning. Students will find this material under the course title AI Fluency for Students.